After two agency contracts and a round of hiring, a studio's head of marketing still cannot get enough different ad ideas into testing each month. His position matches how Anthropic's case study describes the customers of Sett, the Tel Aviv company that builds playable ads (interactive mini-game ads) with AI. Those studios spend hundreds of thousands to millions of dollars monthly on user acquisition, running campaigns across Meta, AppLovin, Unity and Google. They need dozens of playable ads monthly just to learn which concepts perform well enough to scale ad spend behind. They had tried agencies and had tried scaling internal teams, and neither produced enough creative diversity to find winners consistently.